Draft supplier emails form the fourth part of the bid comparison page in Claude for Manufacturing's supplier-quote-request skill. They are not sent. They appear expanded and never inside a collapsed section, with one card per supplier. Each card shows the supplier, the recipient or `[recipient: not on file]`, the subject, the full body, and the draft's status, which is either HELD or SENDABLE.